Wen's pipeline asks an agent for a code review, and on larger changes it ends in an error instead of a clean result. She had copied a very low turn cap from a small example.

In the Claude Agent SDK, when a command sent as `/<name>` reaches the `maxTurns` (TypeScript) or `max_turns` (Python) limit, the query ends with an error result rather than `success`. Two remedies apply if a command might hit the limit. Wen can set the limit high enough for the work to complete, or wrap the `query()` loop in `try`/`catch` in TypeScript or `try`/`except` in Python:

```typescript
try {
  for await (const message of query({
    prompt: "/code-review",
    options: { maxTurns: 2 }
  })) {
    console.log(message);
  }
} catch (error) {
  console.error(`Session ended with an error: ${error}`);
}
```